**Some Google searches cost me money and never lead to a conversion. Can Windsor.ai for Paid Media find them and block them?**

The `/search-terms` command does that job. It is part of Windsor.ai for Paid Media, the plugin that Windsor.ai lists in the Claude marketplace.

```
/search-terms
```

First it finds Google Ads search terms that spend without converting. It then pushes those terms as negative keywords, but only after you confirm. The command is described for Google Ads specifically. For non-converting spend across all connected ad platforms, the plugin has a different command, `/wasted-spend`.